**My `except ValueError` around `get_final_message()` misses the error**

*I stream tool calls in a manual loop with the Anthropic Python SDK and `eager_input_streaming: True`. I wrapped only `stream.get_final_message()` in a try, yet bad JSON still crashes the program. Why?*

The exception comes from the stream iterator, so it is raised while you loop over events, before your guarded line runs. Wrap the whole stream:

```python
try:
    with client.messages.stream(
        model="claude-opus-5-6",
        max_tokens=64000,
        tools=tools,
        messages=messages,
    ) as stream:
        for event in stream:
            if event.type == "input_json":
                print(event.partial_json, end="", flush=True)
        response = stream.get_final_message()
except ValueError:
    ...  # re-issue the turn, with a retry cap
```

Only tool-input JSON that the SDK cannot parse at all raises `ValueError`. Truncated input yields a partial object, and malformed JSON can yield a silently truncated one, so validate the parsed input too.